Above 100,000 rows, a browser-based dashboard is the wrong fit; the stated guidance is "Not suitable for client-side dashboard. Use a BI tool or paginate." One tier down, between 10,000 and 100,000 rows, it is "Pre-aggregate server-side. Embed only aggregated data." A 50,000-row table would thus be summarized first, with only the summary placed in the HTML. Both recommendations come from the data size guidelines in the `/build-dashboard` skill of Anthropic's Data Analyst plugin.